**"Blocked by a spend limit" in Claude Enterprise**

"Blocked by a spend limit" is a section at the top of Organization settings > Usage that gives a view of how spend limits are affecting a Claude Enterprise organization. It is built for usage-based Enterprise plans. Organizations without usage-based seats only see how many members are blocked or near their limit right now.